**Messages sent during tool calls**

A message sent during tool calls in a Claude Agent SDK streaming input session does not reach Claude right away. It arrives once those tool calls have finished. Claude then answers the new message and the earlier one together in a single response. There is one exception: if the turn ends first, Claude begins a new turn for the message. Streaming input is the mode that keeps a session open for more than one message.